**Q: Lots of visitors abandon our registration form. Would letting them use Claude help, or would they end up with one account for our connector and another for the site?**

It targets that problem, and it doesn't split accounts. Signing in with Claude, a beta feature, cuts sign-up drop-off because a new user signs up with the Claude account they already have instead of creating a separate login for you. That same account then works in both places: your connector in Claude and your app or website. Keep another way to log in available for every account, since some people in Claude Enterprise organizations can't sign in with Claude.